**Viewer's guide: what to watch for in "How Anthropic works with Claude Tag in Slack"**

This on-demand Anthropic webinar is about Claude Tag, the @Claude that people work with inside Slack. Its presenters built Claude Tag and use it, and they show the Slack channels where it lives and the prompts they give it. Cat Wu (Head of Product, Claude Code) and Alexander Bricken (Member of Technical Staff) are the featured Anthropic speakers. Viewers can match their question to one of three topics.

**If the question is how Claude Tag works in practice,** watch the live demo. It shows three things: tagging Claude in a Slack thread, ambient triage, and long-running tasks that hand back when they are done.

**If the question is how teams fit it into daily work,** look for the coverage of channels and workflows. Anthropic lists three groups whose everyday use the webinar presents: engineering, data science, and GTM, short for go-to-market.

**If the question is what Claude has access to,** the relevant part is the deep dive into permissions and the agent-identity model. Anthropic frames this topic as an explanation of what Claude can and can't see.

A viewer mainly interested in prompt wording will find it in the presenters' account of their own working habits, since the prompts they use are part of what the session sets out to show.